Tracking Claude spend day over day takes three additions to a query on the beta Usage and Cost Analytics API: a bucket size, an end for the range, and time ordering.

```
GET /v1/organizations/analytics/cost?starting_at=<start>&ending_at=<end>&time_bucket_width=1d&order_by=time
```

The latest day is listed first unless you append `order=asc`, and an empty day has no row. Hourly and per-minute series use `1h` and `1m` in place of `1d`. Whichever of the three you pick for `time_bucket_width`, `ending_at` becomes required.